**Citations: model support**

In the Claude API, citations attach the exact supporting passages from a supplied document to the claims that Claude makes about it. The feature is available on every model, and its Messages API status is Available for all models. Supported model IDs include `claude-opus-5-6`, `claude-sonnet-5-6`, `claude-haiku-5-5` and `claude-haiku-4-5-20251001`. A request turns the feature on by setting `"citations": {"enabled": True}` on a `document` content block, written here in Python syntax.